The `any` and `tool` settings of `tool_choice` make a tool call mandatory in the Claude Messages API. Claude Opus 5 honors both. Claude Fable 5.2 (`claude-fable-5-2`) accepts neither, and either of these shapes yields a 400 error:

```text
tool_choice: {type: "any"}
tool_choice: {type: "tool", ...}
```

Code being migrated from Claude Opus 5 has to drop both forms. The `auto` setting combined with an explicit instruction to call the tool is the basis of the replacement.